# Change request: the "File name" column in our Compliance API export is blank

**Observed.** Our export of `claude_file_uploaded` entries from the Compliance API Activity Feed reads `filename`, and the column is empty on every row.

**Cause.** As of September 24, 2026, activities about a file, project document, or artifact do not include a name or title. `filename` and `title` are always `null`, an empty string, or absent, and that holds for activities recorded before the date, so importing old history again will not fill the column.

**Proposed change.** Add a lookup step that sends the activity's `claude_file_*`, `claude_proj_doc_*`, or `claude_artifact_version_*` ID to the matching metadata endpoint for files and artifacts. The call needs a Compliance Access Key with the `read:compliance_user_data` scope, which differs from the `read:compliance_activities` scope that reading the feed requires.

**Rows that stay blank.** No lookup is possible once the file, document, or artifact has been deleted, or when the activity has no such ID.

**What must not change.** The backfill keeps its current order of operations:

```text
cursor = stored_cursor
loop:
  if cursor is not null:
    page = GET /v1/compliance/activities?after_id={cursor}&limit=100
  else:
    page = GET /v1/compliance/activities?limit=100
  store(page.data)
  if page.last_id is not null:
    cursor = page.last_id
  if not page.has_more: break
persist(cursor)
```

A page is written before the cursor (the `last_id` sent back as `after_id`) moves. A response with a null `last_id` leaves the cursor where it was, and the cursor is saved once, after the loop ends. The new lookup step reads IDs from rows that have already been stored.